"Import" is the option that starts a memory import in Claude's new memory experience. It is found in Settings > Your Claude, or in Settings > Memory in the older Settings layout. Selecting it opens the import flow, which displays the recommended export prompt to run in the previous AI service, along with a text box where the results are pasted. Memory imports work on the web and Claude Desktop.